**Judging a new model on your own research tasks**

Public scores for a newly released model reveal little about how it will handle one scientist's particular work. A personal benchmark, meaning a repeatable test made of tasks that matter to that scientist, shows within minutes whether the new model does better. It is paired with a decision, made ahead of time, about how to act on an improvement. Claude Academy's beta course AI Fluency for Scientists covers this in "Set benchmarks for the progress that matters to you."